**When Cainex's medical coding agent makes a mistake, how does the correction get back into the system?**

Co-founder and CTO Uriah Israel described the loop in Anthropic's "The Claude Code guide for startups" (August 20, 2026). An agent processes a batch, and auditors review both the codes and the model's reasoning in an internal app, with everything versioned and auditable. Claude Code then reads the original predictions, corrections and comments from the database. Each correction is tagged by kind of code, such as diagnosis or procedure, which leads Claude Code to the governing guidance. It revises the part of the agent's instructions that produced the mistake, or writes new guidance for a genuinely new case. Every change is made against versioned instructions and tested on the failed records. The enforced rule is "fix the principle, not the example."